**Anthropic SDK OpenTelemetry options and where to set them**

The OpenTelemetry options of the Anthropic SDK decide what goes into your spans and where those spans are sent. You can set an option in code or, if it has one, through an environment variable. Four options have such a variable:

- content mode: `ANTHROPIC_OPEN_TELEMETRY_TRACES_CONTENT_MODE`
- content limit: `ANTHROPIC_OPEN_TELEMETRY_TRACES_MAX_CONTENT_BYTES`
- propagation of trace headers: `ANTHROPIC_OPEN_TELEMETRY_PROPAGATION`
- turning spans off: `ANTHROPIC_OPEN_TELEMETRY`

The remaining two, `conversation_id` and `tracer_provider`, are set in code.